**Q: I'm using Claude Desktop over SSH with my web app on a cloud VM, and the dev server is running over there. How do I actually look at the app in the browser on my laptop?**

Forward the dev server's port to your computer. In a Claude Desktop SSH session, Claude Code runs on the remote machine, such as your cloud VM, while you work in Claude Desktop locally, and your dev server is on that remote machine as well. Forwarding its port from the remote machine to your laptop is the way to open that dev server in your own browser.